**Q: I've been treating `created_at` in the Claude Compliance API's user list as the day someone joined our org. That's right, isn't it?**

That reading is mistaken. In the response from `GET /v1/compliance/organizations/{org_uuid}/users`, `created_at` is the user account creation timestamp. It is a string in date-time format, for example `2025-03-12T18:22:41.123456Z`.

The organization join date plays a different part: it determines the order of the list. Members in the `data` array are sorted by the date they joined the organization, ascending. The fields on each member are `id`, `created_at`, `email`, `full_name` and `organization_role`, so label `created_at` as account creation in your records rather than as a join date.